Someone on a podcast network's data team added a "remove duplicates" step after seeing one show's project repeated 30 times in a month's Claude cost export, always with the same ID and the same cost code. The monthly figures came out far too low.

Those rows weren't duplicates. In the Usage and Cost Analytics API's reports by project and project tag (beta, header `analytics-usage-cost-2026-08-24`), a project repeats with the same ID and the same tag value when the request sets `time_bucket_width` or groups by another dimension. Each period or combination gets its own row. The parameter is `timeBucketWidth` in Java and PHP and `TimeBucketWidth` in C# and Go.

The team should drop the deduplication and add the project's rows together. Rows that share an ID but show different tag values have another cause: the tag value changed during the range.